**Q: Listing overrides on a PagerDuty schedule needs a date range, correct? And how do I add or drop one?**

Correct. The pagerduty-api skill in Anthropic's claude-tag-plugins repository marks `since` and `until` as required on `GET /schedules/{id}/overrides`. That call also accepts `editable` and `overflow`.

Adding an override uses `POST` on the same path, with a start, an end and the user supplied as a `user_reference`:

```json
{"overrides":[{
  "start":"<start>",
  "end":"<end>",
  "user":{"id":"<user id>","type":"user_reference"}
}]}
```

To remove one, call `DELETE /schedules/{id}/overrides/{oid}`, where `{id}` identifies the schedule and `{oid}` identifies the override.